`~/.config/zoomus.conf` is the configuration file that the Zoom plugin's PulseAudio guide (anthropics/knowledge-work-plugins repository) creates for the Zoom Video SDK for Linux. It holds a `[General]` section with one line, `system.audio.type=default`. The guide makes the `~/.config` directory first and then writes the file:

```bash
mkdir -p ~/.config
cat > ~/.config/zoomus.conf << 'CONFIG'
[General]
system.audio.type=default
CONFIG
```